# Troubleshooting: my uploaded file contains only its own path (Claude Files API, Ruby)

**Symptom.** An application using the Anthropic Ruby SDK uploads `report.pdf` to the Claude Files API, but what was stored is the short text `report.pdf` rather than the PDF.

**Code that produces it.**

```ruby
file = client.files.upload(file: "report.pdf")
```

**Cause.** `client.files.upload` treats a plain Ruby `String` as the data to upload. The SDK never opens the string as a location on disk, so the characters of the filename become the contents of the file.

**Fix when the file is on disk.** Mark the value as a path with `Pathname`, which needs `require "pathname"`, and pass it through `Anthropic::FilePart` with a content type:

```ruby
require "pathname"

file = client.files.upload(
  file: Anthropic::FilePart.new(Pathname("report.pdf"), content_type: "application/pdf")
)
```

Use the `file.id` from this corrected upload in later messages, since it identifies the real PDF.

**When the string really is the content.** Sometimes the data already sits in a variable, such as notes that the program assembled. In that case hand the content to `Anthropic::FilePart` and supply a filename and content type with it:

```ruby
file = client.files.upload(
  file: Anthropic::FilePart.new(content, filename: "notes.txt", content_type: "text/plain")
)
```

**Cleaning up.** The mistaken upload can be dealt with through the remaining methods on `client.files`. Alongside `upload` and `download`, the Ruby SDK provides `list` to find files, `retrieve_metadata` to inspect one, and `delete` to remove it.